**Does the Claude apps gateway fit a 50-connection database?**

Suppose a Claude apps gateway autoscales to six replicas, rolling updates start at most two more, and each replica uses the default pool of five. The deployment needs (6 + 2) × 5 = 40 connections. A PostgreSQL database whose `max_connections` is 50 cannot give all 50 to the gateway. Other clients hold two in this example, and three go by default to `superuser_reserved_connections`, which leaves 50 − 3 − 2 = 45, enough for 40. Managed services can reserve more than three, so their documentation supplies the figure to subtract.